A logistics company prototyped a dispatch assistant in Python and limited Claude to one tool call per response. Teams porting it to other languages can't find the option under its Python spelling.

The Claude API setting is `disable_parallel_tool_use`, which stops Claude from requesting several tools in one response. The Python SDK uses that spelling, but other SDKs name it differently:

- The Java and PHP SDKs call it `disableParallelToolUse`.
- The C# and Go SDKs call it `DisableParallelToolUse`.

Only the first letter's case separates those two forms. The setting is part of the `tool_choice` object and is not a top-level request parameter. Set to `true`, it allows at most one tool call with type `auto`. With `any` or `tool`, on models that support forced tool use, it means exactly one.